Summarized brand decisions and action items often sit in meeting notes, which makes those notes useful when collecting a company's brand material. Transcripts of meetings are valuable too. Both are captured by Granola, the AI notepad for meetings, which is one of the platforms that the discover-brand skill searches in the Brand Voice plugin built by Tribe AI for Claude Cowork.